What engineering needs most from a bug escalation is a set of reproduction steps, according to guidance that Anthropic publishes for support teams. An escalated bug should therefore arrive with those steps included. Ranking them as engineering's number one need is the second of seven best practices in the customer-escalation skill, which ships with Anthropic's customer-support plugin.